New models that were substantially better in quality, and not the tooling around them, were the main reason agentic engineering succeeded at Delivery Hero, in the view of one of its executives. The same Claude case study that carries this view notes that many of the company's platform engineers were skeptical until a new generation of models came in late 2025. The executive who made the claim is Rodrigue Schäfer, who holds the title Vice President of Platform at Delivery Hero.